One amount can be written as $500M on one slide, $500MM on another and $500,000,000 on a third, so comparing a deck's figures requires treating those as equal. After that normalization, values are sorted into categories (revenue, EBITDA, multiples, margins), and a flag is raised when a category holds conflicting values across slides. The script doing this work is `extract_numbers.py`:

```bash
python scripts/extract_numbers.py /tmp/deck_content.md --check
```

It serves ib-check-deck, Anthropic's investment banking deck checker in the Pitch Agent plugin, which rates this step as the likeliest to catch what a human missed on repeated read-throughs.